Users of a terminal poetry toy stare at a blank line until Claude's whole answer arrives. The author, who calls the Claude Messages API over raw HTTP, would like words to appear while they are being generated, and she suspects that this takes a different URL.

Streaming uses the same endpoint, `https://api.anthropic.com/v1/messages`, and the same three headers as an ordinary request. She turns it on by adding `"stream": true` to the JSON body:

```bash
curl https://api.anthropic.com/v1/messages \
  -H "Content-Type: application/json" \
  -H "x-api-key: $ANTHROPIC_API_KEY" \
  -H "anthropic-version: 2026-10-21" \
  -d '{
    "model": "claude-opus-5-6",
    "max_tokens": 64000,
    "stream": true,
    "messages": [{"role": "user", "content": "Write a haiku"}]
  }'
```

The response is then a stream of Server-Sent Events (SSE), a series of named events that each carry JSON data. Her program reads the events as they come and no longer parses one JSON document at the end.